**Large MCP text results are still saved to a file after raising the token limit**

In the Claude Agent SDK, a successful text result of more than 50,000 characters from a Model Context Protocol (MCP) tool goes to a file whatever the token limit is. The exception is a tool that declares the annotation `anthropic/maxResultSizeChars`. Raising the token limit therefore doesn't remove the character rule. That token limit, 25,000 tokens unless changed, is adjusted through the environment variable `MAX_MCP_OUTPUT_TOKENS`.